`multipleOf`, `minimum`, and `maximum` are JSON Schema's numerical constraints, and Claude structured outputs (JSON outputs and strict tool use) don't support them. A schema with any such constraint gets a 400 error with details. This quantity field is rejected:

```json
{ "type": "integer", "multipleOf": 12 }
```

The bare `{ "type": "integer" }` is valid. Most SDK helpers can transform a schema that uses unsupported constraints, which is relevant when the schema comes from an existing data model. Some rules and limits differ on Claude 5.5 and earlier models.